`capabilities.async_tools`, on an item of the Anthropic Terraform provider's `anthropic_models` data source, reports whether the model accepts async tools. The term covers three things: the `wait_20261101` tool, a `tool_result` whose `status` is `running`, and later results for the same tool call. Its Boolean field `supported` carries the answer. When `supported` is false, a request that uses any of the three gets a 400 from that model.

```hcl
data "anthropic_models" "example" {}

output "async_tool_models" {
  value = [for m in data.anthropic_models.example.items : m.id if m.capabilities.async_tools.supported]
}
```